**Our Claude API latency report labels one result "provisional" and several other configurations "indicative". What's the difference?**

Both labels come from counting full passes over the eval. Each of the two chosen results and the baseline (the current setup) needs three full passes, with the final re-run counted among them. A result that has fewer than three is reported as provisional. Other configurations may stay at one pass, and those are marked indicative.

You may be closer to three than you think: a pass in which kept changes were removed one at a time counts for every configuration it runs. Include those passes when you tally each result and the baseline.